**Q: What if I slip a question about my own lease into a cold-call prep session in the Law Student plugin? Will it answer?**

It is written not to give you advice on it. The cold-call-prep skill in anthropics/claude-for-legal has a real-matter check: when a student's question sounds like a real situation rather than a hypothetical, Claude is told to stop. The scripted response begins, "This sounds like a real situation, not a hypothetical. I can't give you legal advice, and you can't give it either — you're not a lawyer yet."

What remains on offer is help with the underlying doctrine. The script closes, "I'm happy to help you understand the general legal concepts involved, but that's study, not advice."